**The MCP Inspector web client's OAuth callback URL**

The MCP Inspector web client receives its OAuth callback at `<origin you opened the Inspector at>/oauth/callback`. By default that is:

```
http://127.0.0.1:6274/oauth/callback
```

The main app server already has an HTTP listener, and that listener serves the callback. The exact value can be copied from the **Redirect URI** field in Server Settings. Since the URL always follows the page's origin, opening the Inspector at `localhost` yields a different redirect URI from opening it at `127.0.0.1`.